A community organiser named Tomás is preparing a talk for new Model Context Protocol (MCP) contributors and wants to point them to a written statement of what the community values. He has heard about a values workshop and wonders whether its result will be public.

Publishing that document belongs to the MCP Governance Working Group, which stewards MCP's stated community values. The group's charter lists "Community values doc public under `docs/community/`" as a work item, and it is the only one of the six active items with the status In progress; the other five are in Planning. Sarah Novotny, the group's interim Lead, champions it, and the target date is 2027-02-28. Tomás should tell his audience that the document is planned to land under `docs/community/`, and that the charter describes it as still under way rather than published.